**`deferred_tool_use` on `SDKResultMessage`**

`deferred_tool_use` is an optional field on the success arm of the TypeScript Agent SDK's result message that holds a pending tool call's `id`, `name` and `input`. It is filled when a `PreToolUse` hook returns `permissionDecision: "defer"`, and the same result has `stop_reason: "tool_deferred"`. Use it to show the request in your own UI, then resume with the same `session_id` to continue.

```typescript
if (message.type === "result" && message.subtype === "success" && message.deferred_tool_use) {
  const { id, name, input } = message.deferred_tool_use;
  console.log(message.session_id, id, name, input);
}
```